**My scheduled Security posture rule crashed overnight. Where should the next run start?**

*It normally looks at whatever was created since the previous run kicked off.*

Start from the last run that completed, and select by storage time. Unless a rule says otherwise, Anthropic's sample Security posture rules run over the time since their last completed run, measured by `stored_at`, the moment you stored each Compliance API Activity Feed activity. A crashed run doesn't move that starting point.

Your usual `created_at` filter is a separate problem. An activity can arrive late, so its `created_at` may fall in a period you already covered, and the rule would skip it. The sample queries leave this range out, so add it yourself in your SIEM.